Kenji develops on Windows inside WSL and tried to get spoken prompts working in Claude Code by installing `sox`. The package installed cleanly, yet Claude Code still says `Voice mode could not find a working audio recorder in WSL`.

The missing piece is a backend. Claude Code voice dictation in WSL requires WSLg, and WSLg sends audio through PulseAudio, not through an ALSA device. Installing `sox` by itself brings in the ALSA backend, which can't record on WSL because no `/dev/snd` device exists there. SoX's PulseAudio backend has to be installed explicitly:

```
sudo apt install sox libsox-fmt-pulse
```

With `libsox-fmt-pulse` added, SoX has the backend that matches how WSLg routes audio. If WSLg isn't available at all, as on WSL1, the alternative is to run Claude Code in native Windows.